**We run our Claude API integration with thinking turned off and plan to move to Sonnet 5.5. Anything to change first? I'm worried about slower responses too.**

Yes, change your thinking configuration before you switch models. Claude Sonnet 5.5 on the Claude API returns an error for requests that set thinking to `disabled`. The replacement is the `between_tools` setting, which turns upfront thinking off. Upfront thinking is the reasoning Claude does before it begins responding. With `between_tools`, Sonnet 5.5 thinks only between tool calls. On your speed concern, total response time with `between_tools` is the same or faster. Move from `disabled` to `between_tools` ahead of the switch so that your requests to Sonnet 5.5 don't return errors.